**`server.config`, `compose.config.yaml` and the timing of edits**

`server.config`, in the Kubernetes server values file, and `compose.config.yaml`, on Docker Compose, hold the server settings of self-hosted Claude Managed Agents. Kubernetes chart values go outside `server.config`. When an upgrade calls for release-specific changes, make them before the maintenance window and in the new release's files only, unless an item says otherwise. The old release won't start if it is given a setting it doesn't support.